# Comparison: `audio_urls` Versus a TTS and Lipsync Chain for Voice Continuity

The QuickDesign skill's voice-continuity reference, kept in the anthropics/claude-plugins-community repository, compares two ways to make several video segments share one voice. It directs Claude to the first: the native `audio_urls` parameter of Seedance 2.0 R2V (reference-to-video), which the QuickDesign CLI exposes as `--reference-audio`. It warns against the second, a chain of voice cloning, text-to-speech (TTS) and lipsync.

In the chained approach, segment 1 is generated natively, which is correct. The run then extracts that audio, clones the voice, produces TTS for segments 2 and 3, generates two silent Seedance R2V clips, lipsyncs both, and concatenates everything.

The figures below are the reference's own.

| Aspect | `audio_urls` | Clone + TTS + lipsync |
|---|---|---|
| Cost | About N times one R2V generation for N segments, with no extra orchestration | About 2x, with roughly 330 wasted credits per video |
| Wall time | About 6-8 minutes | About 12-15 minutes |
| Structure | One parameter on one API call | A separate API call for each step |

**Length drift.** The reference reports the chained result coming out at 35s against a 45s target. The cause is lipsync's `sync_mode=cut_off` setting, which truncates each silent video to the length of its TTS audio.

**Fragility.** Clone, TTS, silent generation and lipsync are each their own call, so the reference notes that a single transient failure in any of them stalls the whole pipeline.